Each run of the `fraud-detection` skill in anthropics/healthcare gets its own directory stamped to the minute, so earlier runs stay side by side. Every script in the skill honors `FRAUD_OUT_DIR`, which points to that directory:

```bash
export FRAUD_OUT_DIR="$CLAUDE_HEALTHCARE_DATA/fraud-detection/out/run-$(date +%Y%m%d-%H%M)"
mkdir -p "$FRAUD_OUT_DIR"
echo "$FRAUD_OUT_DIR"
```

The variable does not persist across separate Bash calls. It has to be re-exported, with the same absolute path that was printed, at the top of every shell block that needs it.